**Workshop agenda: planning a Claude support chatbot before development starts**

This agenda suits a team that has decided to build customer support chat on the Claude API. It follows the planning steps in Anthropic's customer support agent guide and borrows its car insurance example.

**Session 1: Outline the ideal interaction.** Alternate customer moves and Claude moves on a whiteboard until the group agrees on how and when customers are expected to interact with Claude. Engineers should attend, since this outline helps determine the solution's technical requirements.

**Session 2: Put words to the outline (optional).** Have participants write what the customer and Claude would really say in your own use case. Reading the drafts gives the group a feel for the tone, the response length and the amount of detail it wants from Claude.

**Session 3: Sort the moves into tasks.** Two groups from the insurance example show the expected granularity:

| Task | What it covers |
|---|---|
| Greeting and general guidance | Greeting the customer warmly and initiating conversation; giving general information about the company and the interaction |
| Product information | Electric vehicle coverage; unique electric vehicle insurance needs; follow-up questions about the quote or insurance details; links to sources when appropriate |

The example's remaining groups are conversation management and quote generation.

**Session 4: Survey the test range.** Use the task list to see the range of interactions that test cases need to account for. If the group thinks visually, draw an interaction flowchart of the possible inflection points, branching on what the user requests. Some teams find that view helpful.